Create User Profile (`POST /v1/user_profiles`, a beta Claude API endpoint) answers a successful call with HTTP status 200 and a JSON object describing the new profile. The object's `type` field is `"user_profile"`. Its `id` field is the identifier that the platform sends on requests for that end customer, and in Anthropic's example it begins with `uprof_`. An excerpt of the response:

```json
{
  "id": "uprof_011CZkZCu8hGbp5mYRQgUmz9",
  "type": "user_profile"
}
```